Bugs and memory leaks in a stateful Model Context Protocol (MCP) server commonly come from the code that handles session state for each client. That state has to be created, looked after, and garbage-collected in the end, and the server developer writes the logic for all three. SEP-2575, "Make MCP Stateless", created on 2025-06-18, lists this server-side work as one of the costs that motivated a stateless default.